# Administrator FAQ: spend, identity and models in Claude Code (August 2026)

**Our proxy sits behind the Claude apps gateway. Can it tell which person caused which spend?**
It can if you enable `forward_user_identity`. Claude Code 2.1.233 (August 14, 2026) added this opt-in gateway setting on Anthropic upstreams. The signed-in user's identity is sent as headers, and the proxy can use them for per-user spend attribution.

**What is Claude told about a user's email address?**
Claude Code 2.1.234 (August 17, 2026) introduced an instruction that the account email serves only to identify the user. Claude is told not to pass it to unrelated services unless the user requests that.

**A print-mode job logs `[claude-code:unrecognized_model]`. What does it mean?**
A request went out for a model ID that Claude Code doesn't recognize. Version 2.1.233 added this diagnostic line, which is written to stderr. Mapping the ID with `modelOverrides` makes the line stop.

**Where did "Default teammate model" go?**
Version 2.1.234 removed that setting from `/config`.

**Which model do agent-team teammates run on without it?**
They began using the model of the team's leader. The exception is a spawn that names a model, in which case the teammate does not fall back to the leader's.

**Which of these need action from us?**
Identity forwarding does, because it is opt-in. A `modelOverrides` mapping is needed only to silence the stderr line, and naming a model in a spawn matters only when a teammate should differ from the leader.